**Q: To let Claude use our document management system, will we need to export everything first or build an integration?**

A: With iManage, neither step is needed. Anthropic's article "Claude for the legal industry" says the iManage MCP connector gives Claude permission-bound, auditable access to governed iManage content, including matter history, documents and institutional knowledge, eliminating the need for bulk exports or custom integrations. The other document management connector is NetDocuments. It lets Claude search and retrieve documents from a NetDocuments repository and draft new documents based on the team's precedents, while respecting the organization's permissions and governance policies.